**Carrying unfinished thought into a second Claude API request**

A scheduling problem is sent to Claude, and the response ends with `stop_reason` `max_tokens` after every available token went to thinking. The developer would like the reasoning already under way to go on in a follow-up request. The Claude API feature that allows this is Resumable Messages, which applies when thinking has used all of `max_tokens`, the limit that thinking and text share.